**Q: Can I narrow the list of workspaces in the Anthropic Terraform provider to those tied to certain user profiles? And did anything else small come in that release?**

Use the `user_profile_ids` filter on the `anthropic_workspaces` data source, added in version 0.2.0 (2026-12-15). With it, the data source returns only the workspaces that have one of the given user profiles attached, and it accepts at most 10 IDs. Two smaller API additions shipped in the same release: IAM user and root user caller types for Amazon Bedrock, and reporting of automatic approvals of spend-limit increases.